**Decision guide: Claude Code options for print mode, remote sessions and macOS**

Claude Code 2.1.181 and 2.1.183 added several controls that apply in particular kinds of session. Each case below points to one.

**You need to change a setting from the prompt.** Use the `/config key=value` syntax from 2.1.181. It sets any setting and works in interactive sessions, in print mode (`-p`) and in Remote Control. If you do not know the shorthand key, 2.1.183 added a listing.

```
/config --help
/config thinking=false
```

**You run Claude Code with `-p` and request a particular model.** Watch stderr. From 2.1.183, a warning appears when the requested model is deprecated or automatically updated to a newer model, and print mode shows it on stderr. Models set in agent frontmatter are covered too.

**You commit from a web or Remote Control session and do not want the session link.** The `attribution.sessionUrl` setting, added in 2.1.183, omits the claude.ai session link from commits and PRs in those two kinds of session.

**Mobile push notifications arrive while you are at the computer.** Point the `CLAUDE_CLIENT_PRESENCE_FILE` environment variable, new in 2.1.181, at a marker file. It suppresses those notifications while you are at the machine.

**A sandboxed command has to send Apple Events on macOS.** Turn on `sandbox.allowAppleEvents`, also from 2.1.181. The setting is opt-in.